**Q: I've got my Claude Managed Agents agent mostly sketched out in Java, but I can't work out how to attach the agent toolset and tweak settings for the whole set versus one tool. How is that laid out?**

The agent toolset goes in as a single `.addTool(...)` argument on `AgentCreateParams.builder()`, built with `BetaManagedAgentsAgentToolset20260401Params.builder()`. That builder has two levels. `.defaultConfig(...)` holds the toolset's default settings, and each `.addConfig(...)` call holds the settings of one individual tool, so configuring two tools takes two calls.

```java
.addTool(BetaManagedAgentsAgentToolset20260401Params.builder()
    .defaultConfig(BetaManagedAgentsAgentToolsetDefaultConfigParams.builder()
        .permissionPolicy(BetaManagedAgentsAutoPolicy.builder().build())
        .build())
    .addConfig(BetaManagedAgentsWebFetchToolConfigParams.builder().enabled(false).build())
    .addConfig(BetaManagedAgentsWebSearchToolConfigParams.builder().enabled(false).build())
    .build())
```

In this snippet the default is the `auto` permission policy, under which a call can pause for your approval (Java SDK 2.63.0 or later). The two per-tool entries disable `web_fetch` and `web_search`. All these classes are in `com.anthropic.models.beta.agents`.